**Q: Isn't the outside praise for brand.ai basically all about efficiency? I assumed that the Colenso BBDO strategist liked it as an optimization tool.**

Rob Campbell, Chief Strategy Officer at Colenso BBDO, drew the opposite contrast. In Anthropic's case study on brand.ai, which runs its brand management platform on Claude, he said: "A lot of AI is built around optimization and self-serving efficiency. But brand.ai has been born with the desire to liberate." Campbell went on to say that brand.ai was "created for inclusivity and understanding," and that this unlocks potential for brands that most marketing AI models fail to even recognize. The case study uses his comment to illustrate the platform's focus on brand enhancement beyond efficiency alone.